# Code review: a Python summarizer for Claude Code managed-settings activities

This function describes records returned in `data` by the Claude Compliance API endpoint `GET /v1/compliance/activities`.

```python
PREFIX = "org_claude_code_managed_settings_"

def describe(a):
    t = a.get("type")
    if t == PREFIX + "mode_updated":
        return "groups" if a["current_mode"] == "group_based" else "org-wide"
    if t == PREFIX + "assignments_updated":
        return sorted(e["group_id"] for e in a["ranked"])
    if t == PREFIX + "assignment_deactivated":
        return f"rank {a['rank']}" if a.get("rank") else "no rank"
```

**Mode branch.** `current_mode` has three possible values, `"group_based"`, `"org_level"` and `"unspecified"`, and the `else` mislabels the last one as org-wide. The summary also drops `previous_mode`, the serving mode immediately before the change, which takes the same three values.

**Assignments branch.** `ranked` is optional, so indexing it directly can fail. It arrives in rank order, and sorting destroys that order. Each entry also has a `profile_id` (`cmsp_...`) next to its `group_id` (`rbac_group_...`), and the pairing is the useful part.

**Deactivation branch.** `rank` counts from 0, where 0 is first in the ranked list of assignments. A truthiness test reports the first-ranked group as having no rank. The record's `group_id` (the deleted group) and `profile_id` (the profile it had been assigned) belong in the output too.

```python
def describe(a):
    t = a.get("type")
    if t == PREFIX + "mode_updated":
        return (a["previous_mode"], a["current_mode"])
    if t == PREFIX + "assignments_updated":
        return [(e["group_id"], e["profile_id"]) for e in a.get("ranked", [])]
    if t == PREFIX + "assignment_deactivated":
        return (a["group_id"], a["profile_id"], a.get("rank"))
```